Part of a deal's history sits in email and never comes up on a call. So that this written side is available too, Claude can be asked questions that span a user's synced emails, which keeps its picture of a deal from stopping at spoken conversation. The tool providing this is the Claap plugin from the Claude marketplace, since Claap syncs emails alongside the calls it records.